The manager of an online pet-supply shop notices that her orders load fine during a cash forecast, yet nothing shows when the money reaches her bank. The cash-flow-snapshot skill in Anthropic's small-business plugin warns that Shopify payouts may not be readable. The Shopify connector's scopes, the permissions it is granted, exclude Shopify Payments, so payout reads fail while order reads succeed. When that happens, Claude is told to ask the owner for her payout schedule (daily or weekly, and the lag in days) and to model inflows from her answer. The Sources line of the forecast must then say that the timing came from the owner. The skill forbids guessing: a settlement lag is never inferred from order dates or from another store's norm.